A tattoo studio's booking app lets customers send reference art to a design agent. The developer plans a gallery screen that fetches each picture back from the agent server, to avoid storing it twice.

That plan won't work with the Files API of a self-hosted Claude Managed Agents server, which is in preview. Clients can upload files, list them, read their metadata and delete them, but they can't download an upload. The gallery could list what a customer has sent, yet the pictures it displays must come from a copy that the app keeps.

The agent still sees the art. When a message uses a file in an `image` or `document` block, the server includes that file in the session's model requests. Downloads exist only in the other direction, for files that an agent writes under `/mnt/session/outputs`.